Two pub-quiz apps share a codebase and both pay for speedier replies so that the host never waits between questions. The older app's HTTP client attaches `fast-mode-2026-02-01` to every call, and the newer one doesn't. With both moving to Claude Fable 5.2 on the Claude API, the developer wonders which configuration is wrong.

Neither is. Fast mode, turned on with `speed: "fast"` in Messages API requests, doesn't need the `fast-mode-2026-02-01` beta header on Claude Fable 5.2, so the newer app is already complete. On the Claude API, requests that still send the header keep working, so the older app won't break on migration day. The developer can delete the header whenever it is convenient.